After triple-checking the URL for typos, a developer at a bicycle-sharing company still gets "not found" when listing employees' desktop conversations with Claude. Her logging prints only status codes.

Reading the message in the error would settle it. All three local session endpoints of the Compliance API (the list at `GET /v1/compliance/apps/sessions/local`, the single-session lookup, and the messages endpoint) return 404 with `Local sessions are not available.` when local sessions, those on users' machines, are not available to the parent organization. These endpoints exist only for Claude Enterprise organizations. A 404 can have another cause: the retrieve and messages endpoints also return it for a session under zero data retention.

A 503 means something else. The same three endpoints send it while session listings or captured content are temporarily unavailable, so that request is worth repeating later.